**How does Factory pick the default reasoning level for its coding agents?**

Factory chooses the level that gives the best balance of cost and results. The company builds AI coding agents for the enterprise, and the effort setting, which controls how much a model reasons, checks and explores before answering, affects both what its customers pay and how long they wait. Zimu Li, Member of Technical Staff at Factory, said: "We default to the reasoning level that best balances cost and results." Historically, that balance has pointed Factory to a high effort setting. Its testing of Claude Opus 5.5 changed that, since Opus 5.5 held up at medium effort.